**What kind of connector the Claude Tag Vercel connector is**

The Claude Tag Vercel connector works by calling Vercel's HTTP API. Two things it might be mistaken for are different: it is not an MCP (Model Context Protocol) server, and it is not a member's personal claude.ai connector. Claude uses these API calls to check deployment status and logs in channels where the connector is on.